**Sandbox versus agent loop**

The sandbox in a Claude Managed Agents (beta) deployment runs `bash` and the file tools. Environment networking, the tool set and permission policies limit those tools. The agent loop is outside the sandbox by design and runs on Anthropic's servers. Its limits are the tool set, the permission policies and the budget that you set. A budget's amount is in cents, so "500" is $5.